One in three adults live with a chronic condition, even though many treat them as a minority community, and many of those adults look fine on the outside while masking to live a normal life. That view comes from a founder who has a chronic condition himself, as his co-founder does, and who studied social media use among people with chronic illness during an Oxford master's in genomic medicine. He is Marshall Gould, co-founder and CEO of the Claude-based health assistant Juno.